`user_profile_id` is the field on the Claude Platform Admin API's create-workspace call that links an Enterprise Frontier Safeguards (EFS) workspace to a customer. Its value is the customer's user profile ID. The spelling varies with the SDK language:

| SDK | Field name |
| --- | --- |
| Java | `userProfileId` |
| PHP | `userProfileID` |
| C# | `UserProfileID` |
| Go | `UserProfileID` |

Once the workspace has a customer, that customer can't be changed or removed.